`.fileSource(id)` is a shortcut on `DocumentBlockParam.builder()` in the Claude Java SDK. It builds a document block that refers to a Files API document by its id. The finished `DocumentBlockParam` is wrapped in `ContentBlockParam.ofDocument(...)` before it is added to a user message with `.addUserMessageOfContentBlockParams(...)`.

```java
DocumentBlockParam doc = DocumentBlockParam.builder()
    .fileSource(id)
    .build();
```